The bot-authentication reference in the partner-built Zoom plugin (anthropics/knowledge-work-plugins) includes two mistaken beliefs in its list of common mistakes. The first is that JWT signatures are deprecated. Only the JWT App Type is, so Meeting SDK apps continue to use JWT signatures. The second is that a ZAK (Zoom Access Key) token must come from a meeting participant. In reality any Zoom account's ZAK works, and the suggested fix is to use a single service account.